**Q: Do I still have to dig into `response.http_response` to get JSON or iterate over bytes from a raw response in the Anthropic Python SDK?**

That was necessary in 0.x, but v1 removes the detour. The objects returned by `.with_raw_response` now expose `json()`, `iter_bytes()`, `iter_text()` and `iter_lines()` directly. On the sync client, call `response.json()` or `response.iter_bytes()`. On the async client, use `await response.json()` and iterate asynchronously:

```python
response = await client.messages.with_raw_response.create(...)
async for chunk in response.iter_bytes():
    ...
```

`.http_response` itself still exists. It is one of the attributes that v1 left unchanged on both clients, together with `.headers`, `.status_code`, `.url`, `.request_id`, `.retries_taken` and `.elapsed`, so code that reads those needs no edits.